**Two lines that move a Skill's output to local storage**

Saving a spreadsheet made by the Excel Agent Skill takes one fetch and one write in the Claude Python SDK. Start `file_id` at `None`, fill it from the Messages API response, and proceed only if a value was found. This version uses `Path` and `tempfile` from the standard library and a configured `client`:

```python
if file_id:
    output_path = Path(tempfile.gettempdir()) / "quarterly_sales.xlsx"
    file_content = client.files.download(file_id=file_id)
    file_content.write_to_file(output_path)
```

The fetch goes through the Files API with `client.files.download`, and the write is the `write_to_file` method of the returned object.